**Q: Moving a call to our servers sounds fine, except the agent has to read the Claude API response halfway through its task. How does it get the answer?**

Through a custom tool. In Claude Managed Agents (beta), a Claude API call whose result the agent needs during the session should leave the `limited` sandbox and be made from a custom tool that your application runs. The sandbox code stops making the call, your application makes it, and the agent still receives the result within the session.

Two properties matter. The tool should be narrow: if the call summarizes a log file, for example, the tool does that job only. Your application should also check the tool's input, which keeps untrusted input away from a powerful tool.